# Failure behaviour and trusted reads in sec-default

Claude Code's sec-default mod, implemented in `hooks/register.ts` with `hooks/policy/` reading the managed settings, guards an organization's configuration from the user tier, where a person's installed plugins run. These notes describe its inputs and what happens when something breaks.

## The inputs it trusts

Provenance is the event's pinned `e.provider`. Policy is fetched with `$.settings.read({ source: "policy" })`, and a single read covers a burst of tool calls. A user hook cannot rewrite that read, because `settings.*` events continue past the user tier for every caller, sec-default included. A settings event other than a read, when a plugin raises it, passes only if a person caused it.

Other reads get similar treatment. No user hook rewrites what `session.info` returns, `dataRules` among it, and none sees text handed to `session.redact` for masking or changes the result. A `state.get` of a value under `engine`, such as the mode or the rules, cannot be rewritten by a user hook either. A person's plugin can still make these calls and read the values, and a plugin's own state values pass.

## When the policy cannot be read

Provenance and policy both fail closed. An unreadable policy is treated as a policy in force.

## When a required mod stops

A stop lasts while the engine reports that a mod the organization requires is no longer running. During it:

- The built-in copy of sec-default refuses prompts, commands, model requests, tool calls and agents, whoever starts them.
- Nearly all calls a person's plugin makes on `$` are refused, reads included.
- The organization's other plugins keep the rest of their calls, so a hook of theirs that needs no tool or model goes on judging.
- Whatever tells the person of the stop continues past the user tier.